Matches, minor differences, major discrepancies, missing assets, untracked tokens and unmatched positions are the six outcomes flagged when TRES Finance balances are checked against DeBank. They come from comparing token amounts asset by asset for every EVM wallet, counting the tokens that underlie DeFi positions as well. In the TRES Finance plugin for Claude Code, this comparison belongs to the skill `tres-asset-balance-validation`.